A triage team complains that Claude stops for permission each time it updates an issue. Their admin, Yusuf, added an `allow` rule for `"issue_*"`, yet the prompts continue.

The team uses the local GitHub connector, the server built into Claude Desktop on third-party inference, where the entry's `toolPolicy` field decides when Claude asks before calling a write tool. With no policy at all, Claude asks the user before each call to a write tool outside Auto mode, and that prompt can offer an approval for the rest of the task. An `allow` for a wildcard narrower than `"*"`, such as `"issue_*"`, covers no write tool, so Claude goes on asking. The triagers can accept the rest-of-task approval when it is offered. Yusuf could instead `allow` `"*"`, which still leaves out seven irreversible tools, including `merge_pull_request` and `delete_repository`.